A `github_repository` entry in the `resources` list of `client.beta.sessions.create(...)` mounts a GitHub repository into a Claude Managed Agents (beta) session sandbox. Two fields are mandatory: `type`, which must be `"github_repository"`, and `url`. The `mount_path` and `authorization_token` fields in this Python example are optional, and `agent` and `environment` were created earlier.

```python
session = client.beta.sessions.create(
    agent=agent.id,
    environment_id=environment.id,
    resources=[
        {
            "type": "github_repository",
            "url": "https://github.com/org/repo",
            "mount_path": "/workspace/repo",
            "authorization_token": "ghp_your_github_token",
        },
    ],
)
```